**Retiring a single release of an MCP server**

Sometimes only one release of a Model Context Protocol (MCP) server should be unpublished from the MCP Registry (a preview service), for instance a `1.0.0` that is no longer maintained. The release is identified by two arguments at the end of the command line, the server name and then the version, and they go to `mcp-publisher status`:

```bash
# Delete a specific version
mcp-publisher status --status deleted --message "No longer maintained" \
  io.github.my-username/my-server 1.0.0
```

The registry hides the release from default API listings without permanently removing its metadata.